**Getting Claude Code to pick a subagent on its own**

When you want Claude to reach for your custom subagent more readily in Claude Code, edit the subagent's `description` field and include wording such as "use proactively". The description matters because Claude weighs it, together with how your request describes the task and what the current context holds, when deciding whether a subagent should take the work. This process of routing tasks to subagents without an explicit request is called automatic delegation.